**Q: I have `uv` installed. What exactly do I type to scaffold a Python MCP server project? I switch between a Mac and a Windows machine.**

For a Model Context Protocol (MCP) server named `weather`, you create the project, make and activate a virtual environment, install the Python MCP SDK, and add the server file. On macOS/Linux:

```bash
uv init weather
cd weather
uv venv
source .venv/bin/activate
uv add "mcp[cli]"
touch weather.py
```

On Windows:

```powershell
uv init weather
cd weather
uv venv
.venv\Scripts\activate
uv add mcp[cli]
new-item weather.py
```

Three lines differ between the platforms: the activation command, the quotes around `mcp[cli]`, and the command that creates `weather.py`. These steps come from the MCP Python server tutorial, which requires Python 3.11 or higher and SDK 2.4.0 or higher.